List Bundle Credentials is a Claude Tag endpoint in the Claude API's beta organization API. It returns the credentials that belong to a Bundle, and it returns them without any secret. Credentials are one of the five kinds of access in a Bundle, the named set that Claude can use in a Slack channel or workspace; the others are connectors, Plugins, repositories, and domains.